**Q: Opening a stream on a Claude Managed Agents session that has nothing to say yet feels backwards to me. Surely I post the first message, then start listening?**

Do it the other way round, every time. If the kickoff `user.message` goes out first, the agent may process it and emit its first events before your consumer is attached, and you miss them. Open the stream, send the message, then iterate. In TypeScript:

```ts
const stream = await client.beta.sessions.events.stream(session.id)
await client.beta.sessions.events.send(session.id, {
  events: [{ type: 'user.message', content: [{ type: 'text', text: 'Hello' }] }],
})
for await (const event of stream) { /* ... */ }
```

The SSE stream has no replay, so opening it late doesn't deliver what was emitted earlier.